This Claude Compliance API message comes with status 403 and type `permission_error`:

```text
Missing required scopes. Got: ['read:compliance_user_data'] Needed one of: ['read:compliance_activities', 'read:org_audit']
```

The key holds neither accepted scope. With a Compliance Access Key, the scope was left out at creation and cannot be added, so a new key with `read:compliance_activities` is needed. A Console Admin API key also works if it carries that scope, which it does not when it was created while the Compliance API was not enabled. The endpoint behind the error is the Activity Feed, `GET /v1/compliance/activities`.